**My Python MCP server is small and doesn't hold database connections or expose resources. Will it fail the advanced part of the mcp-builder checklist?**

Not for that reason. The Advanced Features group in Anthropic's mcp-builder Python MCP guide is labeled "where applicable," so its items count only when they suit your server. There are five. Context injection is used for logging, progress or elicitation. Resources are registered for appropriate data endpoints. Lifespan management, which initializes resources that persist across requests, is implemented for persistent connections. Structured output types such as TypedDict or Pydantic models are used. Finally, an appropriate transport is configured, either stdio or streamable HTTP. With FastMCP, stdio is the default and suits local tools, while streamable HTTP is for remote servers:

```python
mcp.run(transport="streamable_http", port=8000)
```